Before handing a museum ticketing connector to colleagues, Olga wants a quick way to confirm that Claude can find the login service. So far she has been clicking Connect in claude.ai repeatedly and guessing at the cause of each failure.

Three `curl -i` requests test OAuth discovery, the metadata lookup that Claude performs before connecting to an MCP server that requires authentication. She runs them from a public network:

```bash
curl -i https://your-server.example.com/.well-known/oauth-protected-resource
curl -i https://your-server.example.com/.well-known/oauth-authorization-server
curl -i https://your-server.example.com/.well-known/openid-configuration
```

The first, the protected resource metadata, should return `200` with valid JSON; an endpoint path such as `/mcp` is appended to it. Only one of the other two needs to answer. If her authorization server is on a different host, the protected-resource request goes to the MCP server, and the two authorization-server requests go to the authorization server's issuer host.